What happens if a translation agency's job-intake bot sends a tool definition under a name it already has? The developer asks because a config sync pushes the current `quote_translation` definition into live conversations, sometimes changed and sometimes not.

With the Claude API beta `inline-tools-2026-09-15`, a `tool_addition` block in an appended `role: "system"` message defines a tool by value, and a repeated name is resolved by comparing definitions. A different definition, say a schema with a new rush-delivery field, replaces the tool from that message onward. An identical definition changes nothing, which also makes it safe to resend the message when a request is retried.

One limit applies: the name must stay with the same type of tool. Reusing it for a different type is a 400. The original `tools` array is resent unchanged throughout.